**Reference: the nine tools of the Tactiq plugin**

The Tactiq plugin in the Claude marketplace gives Claude nine tools, which are the named operations the plugin makes available. The plugin's stated purpose is searching, reading and summarising transcripts and summaries of meetings held on Zoom, Microsoft Teams and Google Meet, directly from Claude. Its marketplace listing gives the tools by name, and the names sort into four groups by their opening verb.

| Opening verb | Count | Tool names |
|---|---|---|
| get | 5 | `get_generation_status`, `get_meeting`, `get_meeting_artifact`, `get_transcript`, `get_transcript_excerpts` |
| list | 2 | `list_meeting_artifacts`, `list_recent_meetings` |
| search | 1 | `search_meetings` |
| expand | 1 | `expand_transcript_excerpt` |

Sorting by the nouns in the names gives a second way to remember them. Three names mention transcripts: `get_transcript`, `get_transcript_excerpts` and `expand_transcript_excerpt`. Two mention meeting artifacts: `list_meeting_artifacts` and `get_meeting_artifact`. Three refer to meetings themselves: `search_meetings`, `list_recent_meetings` and `get_meeting`. The remaining name, `get_generation_status`, stands alone.

Singular and plural forms differ between similar names. The excerpt tools are `get_transcript_excerpts` in the plural and `expand_transcript_excerpt` in the singular, while the artifact tools are `list_meeting_artifacts` in the plural and `get_meeting_artifact` in the singular.

The listing sums up what Tactiq delivers to Claude as a user's meetings in the form of transcripts, summaries, quotes and decisions, with sources.